**Our Claude Opus 4.5 integration puts `output_format` in the HTTP request body for structured outputs. Claude Opus 5.6 gives us a 400. Was the field renamed?**

The `output_format` parameter is deprecated, and its value now belongs in `output_config.format`. Move what you were sending into the `format` field of `output_config`. SDK spellings vary: Ruby uses `output_config.format_`, Java and PHP use `outputConfig.format`, and C# and Go use `OutputConfig.Format`.

Your error comes from sending the old parameter in the request body. Claude Opus 5.6 refuses that with a 400 unless the request also carries the `structured-outputs-2025-11-13` beta header. Adding the header avoids that error, but the parameter remains deprecated. Code migrating from Claude Opus 4.1 faces the same change.